**How to date inherited code from its text editor tool version**

Claude's text editor tool lets Claude view and modify text files, and a request names the tool's version in the `type` field of the tool definition. When you take over an unfamiliar integration, search it for `text_editor_` and use the match to work out which capabilities the author was building on.

**If you find `text_editor_20241022`,** the code targets the initial release of October 22, 2024. That version arrived with Claude Sonnet 3.5, which has since been retired. It offered five commands: `view`, `create`, `str_replace`, `insert` and `undo_edit`.

**If you find `text_editor_20250124`,** expect the same five commands. This version was optimized for Claude Sonnet 3.7, and its capabilities were identical to those of its predecessor. The digits in the string differ from the date of its change log entry, March 13, 2025, which marked the introduction of standalone documentation for the tool.

**If you find `text_editor_20250429`,** the author was using the release for Claude 4, dated April 29, 2025. It dropped `undo_edit`, retained all other capabilities, and updated the tool's name to reflect an architecture built around `str_replace`.

**If you find `text_editor_20250728`,** the code uses the update of July 28, 2025. That release fixed some issues and introduced one optional parameter, `max_characters`, which controls truncation when Claude views large files. In all other respects it was identical to `text_editor_20250429`.

One cross-check catches mistakes quickly. A tool definition that sets `max_characters` next to any of the three older version strings has a mismatch, because the parameter is compatible only with `text_editor_20250728` and later versions.